`/var/run/secrets/anthropic.com/token` is an example path where spiffe-helper writes a SPIFFE workload's JWT-SVID identity token. Assign that path to `ANTHROPIC_IDENTITY_TOKEN_FILE`, and also set `ANTHROPIC_FEDERATION_RULE_ID`, `ANTHROPIC_ORGANIZATION_ID`, `ANTHROPIC_SERVICE_ACCOUNT_ID` and `ANTHROPIC_WORKSPACE_ID`. The Anthropic Python SDK client for the Claude API can then be created with no arguments:

```python
import anthropic

client = anthropic.Anthropic()
```

Each token exchange triggers a new read of the file, so the SVID presented is always the latest one after rotation.